The **API token** dialog appears when you click **Create** on a Claude Code cloud scheduled task that has an **API** trigger. It shows the token one time only, so copy the token before you close the dialog. An API trigger starts the task on demand through an HTTP POST to the task's own endpoint with a bearer token. Cloud scheduled tasks in Claude Code, formerly called routines, are in research preview.